**Q: I'm new to Zoom development. Which keys, tokens and IDs do I need in hand before an Electron app using the Meeting SDK can get into a meeting?**

The Meeting SDK Electron runbook in the partner-built Zoom plugin (Anthropic's knowledge-work-plugins repository) lists these required credentials:

- Meeting SDK app credentials: the Client ID and Secret.
- A Meeting SDK signature/JWT, which is generated on your backend.
- Meeting identifiers: the `meetingNumber` and the password.
- A ZAK for host start flows, when needed.

The ZAK is the conditional item. It is the credential tied to starting a meeting as host, and the runbook asks for it only when that flow needs it.